A cloud engineer at an airline reaches Claude through AWS and works with AWS credentials. He copied a teammate's command for listing a workspace on a telemetry destination, but it targets `api.anthropic.com` with a bearer key.

On Claude Platform on AWS, the Add a Telemetry Destination Workspace call goes to a regional host and is signed with SigV4, the AWS request-signing scheme that curl applies through `--aws-sigv4`:

```bash
curl https://aws-external-anthropic.$AWS_REGION.api.aws/v1/organizations/telemetry_destinations/$DESTINATION_ID/workspaces/$WORKSPACE_ID \
    -X POST \
    -H 'anthropic-version: 2026-10-21' \
    --aws-sigv4 "aws:amz:$AWS_REGION:aws-external-anthropic" \
    --user "$AWS_ACCESS_KEY_ID:$AWS_SECRET_ACCESS_KEY" \
    -H "x-amz-security-token: $AWS_SESSION_TOKEN" \
    -H "anthropic-workspace-id: $ANTHROPIC_AWS_WORKSPACE_ID"
```

The access key pair goes in `--user`, and the session token goes in `x-amz-security-token`. Two workspace variables appear: `$WORKSPACE_ID` in the path names the workspace being added, while `$ANTHROPIC_AWS_WORKSPACE_ID` fills the `anthropic-workspace-id` header.